**Bringing a bucket up to the current setup file**

Updating a Google Cloud customer-owned storage bucket for Enterprise Frontier Safeguards (beta) begins with adding new Anthropic accounts to the places you listed them. In the Claude Console, **Finish setup** takes your project ID and supplies a file that overwrites the old one in your folder. Follow `terraform init` with your apply command, values unchanged; a plan that fails, destroys, or replaces anything gets `no` and a message to your Anthropic account team. Ten minutes later, click **Test setup** or resend the Admin API activate request. Do this when either reports an earlier setup template.